What a GitHub App installation covers decides which repositories the App reaches for a Claude Tag Bundle, whether the host is github.com or GitHub Enterprise. An installation that has been suspended doesn't qualify, and neither does an individual's personal account. In the beta Claude Tag API for Claude Enterprise organizations, neither case counts as a connected GitHub organization.